**Experienced with text pipelines, new to Claude's PDF feature. Should I think of it as a text parser when I plan for edge cases?**

Plan for it as a vision task. PDF support on Claude Platform relies on Claude's vision capabilities, and each page is processed as an image. You can ask about pictures, charts, and tables as well as text. The consequence for planning is that the limitations and considerations that apply to Claude's other vision tasks apply to PDFs too. If you have already accounted for those limits when sending images to Claude, carry the same expectations over to PDFs sent in `document` content blocks through the Messages API.